# Extended Thinking in Claude on Amazon Bedrock

Extended thinking is a Claude feature that lets the model work through a complex problem before it writes its final response. It resembles an internal monologue: the reasoning shows how Claude divides the problem, which factors it considers and how it reaches a conclusion. Developers use that visibility to understand and debug complex tasks.

## The shape of a response

Without thinking, Claude replies with text alone. With extended thinking enabled on Amazon Bedrock, the response has two parts:

- **Reasoning content part:** Claude's internal thinking process.
- **Text part:** the final response that the request asked for.

A request such as "Write a short guide on recursion" therefore returns the reasoning first and the finished guide after it.

## What thinking buys and what it costs

The benefit is better accuracy on complex tasks. Two costs come with it. Requests are more expensive, because every thinking token is paid for, and latency rises, because reasoning takes time.

## Who decides how much to think

On current models, such as Claude Opus 5 and Claude Sonnet 5, thinking runs as *adaptive thinking* and is on by default. Claude itself judges how much reasoning a request needs, so the developer has no token budget to manage. A simple question often returns quickly, while a harder one receives more reasoning time. These models leave the reasoning text out of the response unless the request asks for it.